A university research-computing admin hosts a plugin on the department's own GitLab server and another on Azure DevOps. She tried writing `your-group/formatter` as the address in her Claude Code `marketplace.json`, and she also wonders whether the Azure address needs `.git` added to the end.

The `url` plugin source fits any git repository reached by URL. It takes a full git URL beginning with `https://`, `http://`, `file://`, or `git@`, and it does not accept `owner/repo` shorthand:

```json
{
  "name": "formatter",
  "source": {
    "source": "url",
    "url": "https://gitlab.example.com/your-group/formatter.git",
    "ref": "main"
  }
}
```

No `.git` suffix is required, so Azure DevOps and AWS CodeCommit URLs work as written. This plugin source differs from the `url` marketplace source, which is a direct link to a `marketplace.json` file.